A product manager at a tutoring startup has a rough idea: students should be able to join video lessons from inside the company's app, and something on Zoom's side will probably be involved. She has no idea where to begin and wants a single first step with Claude.

The Zoom plugin gives her one. It is a partner-built Claude plugin kept in the GitHub repository anthropics/knowledge-work-plugins under `partner-built/zoom-plugin`, and it helps plan, build and debug Zoom integrations. Among its skills is one named `start`, which is the plugin's default entry skill for any Zoom integration or app idea. After installing the directory as a local Claude plugin, she types the slash workflow `/start` and describes the tutoring idea. The skill exists to take a Zoom app idea and route it to the right product and build path.